Cyera's marketing team now gives every member an Asana agent, as described in Anthropic's Claude Enterprise case study. Its Asana tickets and requests used to be reviewed in a weekly meeting of an hour or more, and they bounced back and forth when a Figma file or a URL was missing. Gatekeeper agents now catch the missing pieces before a ticket is submitted, and the marketer who runs the review has an agent that polls the rest. Cyera's Joe Tustin said, "It saved her maybe 12 hours a week."